**Q: Isn't "least agency" just Anthropic's new name for least privilege?**

No on both counts. The term was coined by OWASP, as Anthropic's Zero Trust for AI agents guide itself states, and it extends least privilege to agentic applications instead of renaming it. Least privilege constrains what users and systems can access. Least agency goes further by restricting what each agent tool can do, how often, and where. One example from the guide is an email summarizer that gets no send or delete rights.